**Who decides when an MCP tool runs, and how it is presented**

A developer building an application on the Model Context Protocol (MCP) is free to choose how tools, the server-exposed operations a model can call, are surfaced to people, since the 2026-07-28 protocol requires no particular interaction pattern. The design does expect that the language model can find the available tools and call them automatically, based on the user's prompts and the surrounding context. Because discovery and invocation can be driven by the model in this way, MCP describes its tools as model-controlled.